An automation developer has a nightly script that picks up an earlier Claude Code session with `-p` and sends a follow-up prompt. One morning the log shows that her prompt never got to Claude. The earlier session had left a tool call deferred, and that tool wasn't available in the resumed run.

That matches Claude Code's default behavior. When a session resumes with `-p` and the tool behind a deferred tool call is unavailable, the call remains pending, and a prompt sent at that point does not reach Claude.

To avoid the stall, she sets `CLAUDE_CODE_DROP_UNAVAILABLE_DEFERRED_TOOL` to `1` in the script's environment before the resume step:

```bash
export CLAUDE_CODE_DROP_UNAVAILABLE_DEFERRED_TOOL=1
```

Claude Code then drops the deferred call whose tool is missing instead of leaving it pending. The variable requires Claude Code v2.1.319 or later.